A hedge fund analyst asks Claude to value a listed retailer but supplies only the ticker, and wonders where the numbers will come from. The dcf-model skill in Anthropic's financial-services repository sets out the data gathering at the start of a discounted cash flow (DCF) build. For market data, it tells Claude to check for available MCP servers (connected data sources), use web search/fetch for stock prices, beta and other market metrics, and ask the user if specific data is needed. For historical financials, Claude is told to check available MCP servers such as Daloopa, then request the figures from the user if they are not available via MCP. Manual extraction from 10-Ks, the filings on SEC EDGAR, is the fallback. The analyst may therefore be asked to provide some figures.